The JSON output schema compilation limit on Claude Opus 5.6 and Claude Sonnet 5.6 restricts how much time an organization can use compiling schemas. Certain setups hit it more readily, even when only one schema is in use: Amazon Bedrock, Vertex AI, HIPAA readiness, and a customer-managed encryption key. In these setups the remedy is to send requests more slowly.